**Q: Users of my Claude app on Amazon Bedrock can upload whatever files they like, and I have no idea how the text will be formatted. Which chunking method is safest?**

Character-based chunking is often your safest bet for user-uploaded documents with no formatting guarantees. It cuts text by character count, so it works with any document type, which makes it the most reliable fallback for a RAG (Retrieval Augmented Generation) pipeline. The alternatives assume more about the input: section-based chunking needs structured documents, and sentence-based chunking can struggle with code or technical text. The Claude Academy course "Claude with Amazon Bedrock" implements it in Python as `chunk_by_char(text, chunk_size=150, chunk_overlap=20)`. Expect words to be cut mid-sentence, and keep some overlap between neighboring chunks so context survives at the boundaries.